Does switching between the Google managed and Anthropic managed versions of Claude Models on Google Cloud change how Claude Opus 4.6 is named? It does not, since both use one identifier. The Claude API, Microsoft Foundry, and Claude Platform on AWS share it too, which leaves Amazon Bedrock as the only one of six platforms with a different form. The string common to the other five is `claude-opus-4-6`.